Staying within token limits is the reason the clinical-trial-protocol skill (anthropics/healthcare repository) does not draft a whole protocol in one pass. A structural framework is written first, and subsequent phases append the intervention details and operational content that finish it. The part responsible for that framework, restricted to Sections 1-6, is the Protocol Foundation subskill.